**Glossary: thinking terms for tool-using agents on Claude Platform**

**Adaptive thinking.** The thinking mode that a Messages API request selects with `"type": "adaptive"` in its `thinking` parameter. Interleaved thinking is one part of it. Managed Agents sets adaptive thinking on the developer's behalf.

**Interleaved thinking.** Reasoning that falls between tool calls. Once a tool has returned, Claude can consider the result before it issues another call or gives its answer, so each step rests on what the latest result showed. For an agent, the benefit is a plan that follows the findings as they arrive and is not fixed at the outset. The Messages API has the feature on by default. Managed Agents has it always on. Claude Opus 4.5 and Claude Haiku 4.5 are exceptions: they interleave only with extended thinking, which is deprecated, and a beta.

**Thinking once.** The pattern when thinking is not interleaved. All of Claude's reasoning comes at the opening of its turn, and no further thinking follows the tool results.

**Progress updates.** A separate feature for apps that want a status line for users between tool calls and no reasoning on screen. An interface with that requirement should use progress updates instead of displaying interleaved thinking.

**Zero data retention (ZDR).** An arrangement for which Claude Platform lists eligibility by feature. Interleaved thinking is eligible, and restrictions apply to Covered Models.